MCP servers is one of the fields that the Claude Console agent builder (beta) offers for a Claude Managed Agents agent. It involves two actions. The developer adds a remote MCP server by giving its URL, and the developer authenticates the agent. Authentication is what allows the agent to take action on the developer's behalf. The other fields of the agent definition cover the model and system prompt, tools, and skills.